**What a coordinating agent should deliver**

An agent that coordinates a multi-step workflow can close its work with a "Workflow Execution Report" listing Completed Phases, Results and, where applicable, Next Steps. Along the way it is expected to finish every phase successfully, deal with errors gracefully, keep the user informed of progress and verify the final state. Those four standards and that report layout belong to Orchestration Agents, the fourth template in `system-prompt-design.md`, which ships with the agent-development skill of the plugin-dev plugin for Claude Code.